Web search on the Claude API is billed in two parts. The first is usage-based: $10 USD for every 1,000 searches. The second is token-based: content that the search generates is charged at standard token costs for the model. One exception reduces the first part, since a web search that fails with an error is not billed. A full cost figure for the tool is the fee for the billed searches plus the token cost of what they produced.